After a week of experiments, a team lead has several tasks that an AI model failed to finish, and he is tempted to delete his notes as wasted effort.

Ramp CTO Rahul Sengottuvelu's argument points the other way. In Office Hours with Boris Cherny, he said: "Really understanding what the boundary of where these models break is very important, because those are the problems that we would want our people to try when the next Fable comes out or the next release comes up."

He made the point after describing how he gave Fable deep, critical problems in Ramp's monolithic Python codebase, namely fixing import cycles and making the app lazy. On that reasoning, the team lead's failed tasks mark the current boundary and are the ones to try again at the next release.